When a non-streaming request times out, Claude Code can send it again. A user who wants a ceiling on those repeat attempts can set one on v2.1.285 or later, and a ceiling of `0` means the first timeout already fails the request. The number goes in `CLAUDE_CODE_NONSTREAMING_TIMEOUT_RETRIES`; the settings file below limits re-sends to two.

```json
{
  "env": {
    "CLAUDE_CODE_NONSTREAMING_TIMEOUT_RETRIES": "2"
  }
}
```